**Review comments on an on-call runbook for a Claude API job**

A developer runs a report-summarizing job on the Claude API. It is funded by the monthly API credits that come with a Claude Ultra plan, sent to a linked Claude Console organization that is not invoiced through Anthropic sales. The draft runbook reads:

```text
Symptom: requests return
"Your credit balance is too low to access the Anthropic API. Please go to Plans & Billing to upgrade or purchase credits."
1. Wait; overage will be billed to the Ultra subscription.
2. Rerun the job unchanged.
```

**Symptom line: keep it.** That is the exact message the Claude API returns when the organization's credit balance is exhausted.

**Step 1: wrong.** API usage is never charged to the Claude plan. With no credits left, requests stop until the next monthly credits arrive. Replace the step with the real remedies: purchase credits, or turn on auto-reload, on the Console Billing page at `platform.claude.com/spending/billing`.

**Missing note.** Explain why the job may not fail the moment the included credits are gone. If the organization also holds purchased credits, requests carry on using them, and auto-reload, when enabled, refills that purchased balance. The error means that nothing remains in either place.

**Step 2: improve it.** Nobody reads these summaries until the next morning, so the job doesn't need an immediate response. Moving it to the Message Batches API, which costs 50 percent less, would use fewer credits for the same reports.